**I set `inferenceMaxTokensPerWindow` as a hard cap, yet one user's usage in Claude Desktop went past it. Is that a bug?**

It's intended. For third-party (3P) deployments, Claude Desktop v20.12914.0 (2026-12-31) changed what happens at that token limit: Claude finishes the message it's writing and the steps in it, then stops. Usage can therefore go somewhat over. Claude still stops at once over SSH, in WSL, with a message waiting, or with work running in the background.

To hear about these moments, watch for `custom3p_token_limit_reached`. The same version added this record, which goes to your OpenTelemetry collector when a user reaches `inferenceMaxTokensPerWindow`, so that your system can alert you.